Having shipped a Zoom video app on Windows, where the SDK drew the picture into a window for her, Grace starts the Linux port and cannot find the equivalent call.

It doesn't exist. According to the Zoom plugin's guide in Anthropic's knowledge-work-plugins repository, the Linux Zoom Video SDK has no Canvas API, the built-in rendering that Windows (to an HWND) and macOS (to an NSView) provide. On Linux, the Raw Data Pipe, which delivers uncompressed YUV420 frames, is the only rendering option. Developers must render manually with a framework of their choice: Qt, GTK, SDL2 or OpenGL. YUV-to-RGB conversion is required for most UIs. Grace therefore implements `IZoomVideoSDKRawDataPipeDelegate`, as in the guide's `VideoRenderer` class, and subscribes it to a user's video:

```cpp
IZoomVideoSDKRawDataPipe* pipe = user->GetVideoPipe();
pipe->subscribe(ZoomVideoSDKResolution_720P, new VideoRenderer());
```

Her delegate then draws each frame that arrives in `onRawDataFrameReceived`.